An Outcome in Claude Managed Agents (beta) adds an independent grader agent, and copying the rubric into the writer agent's system prompt does not replace it. You can put the rubric there, and doing so helps the writer aim better. The writer is still grading its own work, however. It will report a pass whenever it believes it passed, it will not refetch a URL that it already cited, and it will not notice that a remembered quote differs slightly from the text on the page.